An orchard cooperative set up its link between Claude and a harvest-planning server a while ago, and a new maintainer wants to bring the old install up to date without losing the existing connection's identity.

The install uses chart 1.x of the Anthropic Helm chart for MCP tunnels on Claude Platform (research preview). Chart 2.0.0 relocated the tunnel ID, so three edits come before the upgrade:

1. In `values.yaml`, put the `tnl_...` value under `tunnel.id`.
2. Delete `api.wif.tunnelId`, its 1.x location.
3. In the Claude Console, change the federation rule's scope from `org:manage_tunnels` to `workspace:manage_tunnels`.

```yaml
tunnel:
  id: tnl_...
```

Forgetting the first edit is safe. When `tunnel.id` is unset, the setup component reuses the ID already stored in the `mcp-tunnel` Secret on re-run. Moving the value explicitly keeps `values.yaml` accurate.